Zoom's chatbot-nodejs-quickstart is an official tutorial series for Team Chat chatbots that runs 9 episodes, from setup to advanced features. As listed in the Zoom plugin's samples reference in Anthropic's knowledge-work-plugins repository, the topics are Setup & Send Messages, Handle Events, Slash Commands, Markdown & Emojis, Reactions & Interactive Messages, Threaded Replies, Search Messages via API, Scheduling Messages, and Zoom Workplace App Integration.